**Briefing: agentic coding for new engineers, product managers and designers**

Anthropic's guide on scaling agentic coding across an organization gives four examples of what agentic coding tools, meaning AI systems that act as autonomous coding agents, can do. The examples are legacy codebase modernization, faster onboarding, automated incident response, and support for non-technical contributors. This briefing covers the second and the fourth.

**Onboarding.** An engineer who has just joined a team may face a complex codebase. Anthropic says that agentic coding tools let that engineer explore and understand it by simply asking questions. The questions can concern the architecture, the dependencies, or the details of the implementation.

**Non-technical contributors.** Two roles illustrate this use. A product manager can write requirements with knowledge of the constraints that actually exist in the codebase. A designer can take Figma mockups and turn them into functional prototypes.

**Scope of the list.** Anthropic presents the four uses as examples and states that they only scratch the surface of what is possible. For additional use cases and examples, the guide points readers to an article on how Anthropic teams use Claude Code.